Amazon Bedrock applies its own permission policy defaults for Claude Managed Agents (beta). An agent toolset or MCP toolset that a request sends without a permission policy gets `auto`, under which the server allows the call, denies it or asks you. Where `auto` isn't available, the toolset gets `always_ask`, so each call waits for approval. The Claude API differs: its agent toolset defaults to `always_allow`, and its MCP toolsets default to `always_ask`.